Power Digital, a marketing agency, was using Claude across the company when Anthropic wrote about it on September 23, 2026. The work ranged from client deliverables and finance operations to the models built into Power Digital's own products. Anthropic's article said usage had grown from about 12 engineers in January to more than 800 people.